Teammates who build on the Claude API need a shared vocabulary, both for Claude and for language models more broadly. When one of them asks where the key terms and concepts are gathered, the answer is a single page of the Claude Platform documentation, at https://platform.claude.com/docs/en/about-claude/glossary. That page, one of the platform's learning resources, is the Glossary.